**Two ways of writing the same message**

During a code review at a travel booking company, Sofia notices that one colleague sends message text to Claude as plain text while another wraps it in a list. She wonders whether one form is a mistake that changes the request.

Both are valid in the Messages API, including inside the `params` of a request to the Message Batches API (beta endpoint `POST /v1/messages/batches`). An input message's `content` can be a single string or an array of content blocks, each with a specific `type`. A string is shorthand for an array containing one block of type `"text"`, so these two messages are equivalent:

```json
{"role": "user", "content": "Hello, Claude"}
```

```json
{"role": "user", "content": [{"type": "text", "text": "Hello, Claude"}]}
```

Sofia can approve either form or standardize on one for consistency.